Priya runs the observability stack at a logistics firm. Her dashboard lumps all Claude activity together, and she wants separate panels for chatting, coding, and the app's own behavior.

Claude Desktop on third-party (3P) already separates this data in its OpenTelemetry export, which sends logs and metrics to the collector set in `otlpEndpoint`. She can filter each panel on `service.name`:

* `cowork`: chats and tasks
* `claude-code-desktop`: Code sessions, unless `otlpResourceAttributes` sets another `service.name`
* `claude-desktop`: the desktop application's own events
* `claude-code`, or the `service.name` that you set: signed-in terminals

The fourth stream applies only if the organization manages Claude Code in the terminal from the Enterprise Admin Console. If someone has set a custom `service.name` in `otlpResourceAttributes`, Priya's Code panel must filter on that value instead of `claude-code-desktop`.